`VideoTile` is a React component in the video-rendering guide of the Zoom plugin for Claude that shows one participant's video with the Zoom Video SDK for Web. Its props are `userId`, `stream` and an optional `quality` that defaults to `VideoQuality.Video_360P`. Within `useEffect` it awaits `stream.attachVideo(userId, quality)`, checks a `mounted` flag, clears the container ref and appends the element. The effect's cleanup calls `stream.detachVideo(userId)` when the video was attached.

```typescript
const element = await stream.attachVideo(userId, quality);
if (mounted && containerRef.current) {
  containerRef.current.innerHTML = '';
  containerRef.current.appendChild(element);
  setIsAttached(true);
}
```